**Do I really have to deploy my MCP server somewhere before I can try it in a claude.ai chat? It's still half finished on my laptop.**

Not for testing. You can expose a server that is still running on your own machine through a tunnel, then test it in Claude as a custom connector, which is an MCP server added to your account by URL. The tunnel matters because claude.ai, the Claude desktop and mobile apps, and Cowork connect to such connectors from Anthropic's infrastructure over the internet, where `localhost` isn't reachable. Once it's exposed, check the connection, the tool list, and a real call from a chat. Remember that a server without sign-in, like the quickstart `roll_dice` server, lets anyone who can reach it call its tools.